**Which API does our gateway have to speak for Claude Desktop on 3P?**

The Messages API. An LLM gateway for Claude Desktop on 3P (third-party) must implement it, and this requirement affects every session. Some other gateway requirements touch only certain features or models, such as Auto mode or models marked as supporting 1M tokens, but this one applies in both the Claude tab and the Code tab, since sessions in both run on Claude Code and send their requests to the gateway.

If your gateway forwards to a provider with a different request format, such as Amazon Bedrock, start with the guidance titled "Format mismatch with the upstream."